The README of anthropics/claude-plugins-official carries a warning marked "Important": "Make sure you trust a plugin before installing, updating, or using it." Anthropic gives its reason directly. It does not control which MCP servers, files or other software a plugin includes, and it cannot verify that they will work as intended or that they won't change. For further details, users are directed to each plugin's homepage.